A print shop's tablet downloads the agent's press-calibration note in the morning, loses Wi-Fi on the shop floor, and uploads the operator's edits hours later. Changes made at the front desk in between silently disappear.

Claude Managed Agents (beta) stores that note as a memory, a text document in a memory store, and UpdateMemory offers an optional `precondition` for this case. The tablet sends the SHA-256 hash of the content that it expects the memory to hold:

```
POST /v1/memory_stores/{memory_store_id}/memories/{memory_id}
anthropic-beta: agent-memory-2026-07-22

{
  "content": "<operator's edited note>",
  "precondition": {"type": "content_sha256", "content_sha256": "<hash of the morning copy>"}
}
```

If the stored content doesn't match that hash, the update fails with `409` and `memory_precondition_failed_error` instead of overwriting the front desk's work. The tablet can then fetch the current text with GetMemory and let the operator merge. No other memory operation accepts `precondition`.